**Q: I already have media that needs fixing, such as poor lighting or an unwanted object in the shot. Can fal Agent work on existing files?**

According to fal, it can. fal Agent, the creative agent powered by Claude and built on fal's generative media platform, edits and refines assets in addition to generating new ones. fal's Claude Marketplace listing names four transformations for existing media: relighting, camera control, object removal, and style transfer. It ends that list with "and more," so the four are examples and not the full set. Of the named options, relighting corresponds to your lighting problem and object removal to the unwanted object.